**Access requirements for List User Activity**

The List User Activity endpoint of the Claude API, `GET /v1/organizations/analytics/users`, has two access conditions. First, the organization must be on a Claude Enterprise plan, because the endpoint is available only on that plan. Second, the request must use an API key that has the `read:analytics` scope. With both in place, the endpoint returns per-user activity metrics for the members of the organization.